How should a wealth adviser's assistant lay out slide text so that a heading sits above two supporting points in the same text area? The SKILL.md template generated by the ppt-template-creator skill, in the financial-analysis plugin of Anthropic's anthropics/financial-services repository, handles this with paragraph levels. Level 0 marks a section header, and level 1 marks a bullet point. The content is held as a list of `(text, level)` tuples, so each line carries its words and its rank together:

```python
content = [
    ("Section Header", 0),
    ("First bullet point", 1),
    ("Second bullet point", 1),
]
```

Each tuple then becomes one paragraph in the placeholder, with the number assigned to the paragraph's `level`. The assistant types no bullet characters, since the template's slide master handles that formatting.